A data engineer, Hana, added her server to the approved SSH hosts in Claude Desktop's in-app configuration window, yet the app still refuses to connect. Her IT team has deployed its own list.

Claude Desktop looks for `sshHostAllowlist`, the list of hosts allowed for SSH remote sessions, in this order:

1. A Claude Desktop configuration that an administrator delivers through machine-scoped device management (`HKLM` policy on Windows, a configuration profile on macOS, `/etc/claude-desktop` on Linux), the Enterprise Admin Console, or a trusted bootstrap server (a `bootstrapUrl` set through device management or covered by `trustBootstrapDelivery`).
2. Claude Code's managed settings on the device.
3. A Claude Desktop configuration that the user applied locally in the in-app configuration window. User-scope registry policy (`HKCU`) counts as applied locally.

If it finds none, SSH remote sessions are off. Hana's list comes last, so IT has to add her server to theirs.